**Lab notebook: establishing a preserved-thinking baseline on Claude Fable 5.1**

The entries below are illustrative. The subject is a coding assistant on the Claude API whose harness trims old tool results. Under preserved thinking, editing an earlier turn invalidates the `thinking` blocks after it, and in `drop_block` mode the API drops them.

*Run 1.* We captured twenty conversations of quick one-line exchanges and replayed them with the script `drop_block_probe.py`. No conversation broke. The assistant turns turned out to hold no thinking at all. Claude Fable 5.1 at its default effort often replies to a short turn without a thinking block, so a set of short exchanges can be empty throughout. We discarded the run, since a zero counts only when most turns replay thinking.

*Recapture.* A capture made to test the harness has two ways to get thinking into the assistant turns: harder tasks, or a higher `output_config.effort` during capture. On Claude Fable 5.2 the value to use is `"max"`. We chose multi-step debugging tasks, stayed on Claude Fable 5.1, and kept the system prompt, tools and history handling identical to production.

*Run 2.* Most turns now replayed thinking. Six of the twenty conversations had a first break, so the baseline is 30%: the share of conversations with a first break.

*Tracing.* For each request we had logged a client-side digest, meaning hashes of the canonical `system`, the name-keyed `tools`, and the `messages` up to each replayed thinking block. We took the first-break turn of each broken conversation to the harness code. The request where the digest changed is the one immediately after the edit, and in all six cases it followed the trimming step.

*Next.* After the fix we will replay a fresh capture of the same reasoning-heavy tasks, where a zero is meaningful.